`tool_choice` is deliberately absent from the batched one-shot request in the Claude Cookbook guide "Cost Optimization on the Claude API" (August 2026), because forcing a tool call suppresses the thinking pass. That request runs on Sonnet with adaptive thinking and medium effort. It sets `max_tokens` to 16,000, since a single request now holds the thinking that a whole multi-turn tool loop used to spread out. In this Python SDK `params` fragment, `SONNET` holds the model ID and `terminal_tools` lists the decision tools:

```python
"model": SONNET,
"max_tokens": 16_000,
"thinking": {"type": "adaptive"},
"output_config": {"effort": "medium"},
"tools": terminal_tools,
```